**Download File: what goes in the URL?**

*Claude API file download. Do I pass the filename, or something else?*

You pass the file's ID. The Claude API's Download File endpoint, `GET /v1/files/{file_id}/content`, has exactly one path parameter, `file_id`, which is a string holding the ID of the File. It sits between `/v1/files/` and `/content`. With the ID stored in a shell variable called `FILE_ID`, the request looks like this:

```bash
curl https://api.anthropic.com/v1/files/$FILE_ID/content \
    -H 'anthropic-version: 2026-10-21' \
    -H "Authorization: Bearer $ANTHROPIC_API_KEY"
```

Make sure the ID belongs to a file that a tool generated, such as output from the code execution tool, since no other files can be downloaded.